# Troubleshooting: the Claude apps gateway won't start after a Bedrock guardrail change

**Symptom:** you edited the `guardrail` block of an Amazon Bedrock upstream in `gateway.yaml`, and the Claude apps gateway no longer boots. An upstream is an entry in the `upstreams` list that receives inference requests. The `guardrail` block requires Claude Code v2.1.281 or later on the gateway server. Check these causes.

**The version number is unquoted.** `version: 1` fails at boot; write `version: "1"`. The field holds a published version number or `DRAFT`, next to an `id` that is the guardrail ID or full ARN.

**Only some Bedrock upstreams have a guardrail.** The gateway accepts `guardrail` on all `bedrock` upstreams or on none of them. A mix is refused because failover could route a request to the unguarded one.

**A `mantle` upstream is in the list.** The guardrail covers Bedrock upstreams only. Requests to another provider go out without it, but when that provider is `mantle` the gateway refuses to start.

**The gateway exits with `Unrecognized key(s) in object: 'input_tagging'`.** The server runs a version that lacks the key. `input_tagging` needs Claude Code v2.1.316 or later on the gateway server.

**The `input_tagging` values differ.** This key makes the gateway add the input tags that the guardrail's prompt attacks filter needs. It goes inside the `guardrail` block and must have the same value on every `bedrock` upstream.

A valid upstream looks like this:

```yaml
upstreams:
  - provider: bedrock
    region: us-east-1
    auth: {}
    guardrail:
      id: gr-abc123
      version: "1"
      input_tagging: user_messages
```

Restart the gateway after setting `input_tagging`, and try it on a test gateway first. According to Amazon Bedrock's documentation, every filter in the guardrail stops evaluating untagged content once a request carries input tags.